**Rule frontmatter in Claude Code: `paths` only**

`paths` is the single frontmatter field that Claude Code reads from a rule file in `.claude/rules/`. It holds glob patterns that scope the rule to matching files, it is optional, and its value can be either a YAML list or a comma-separated string. Other fields placed between the `---` markers are ignored and raise no error. Before the rule enters Claude's context, Claude Code removes the frontmatter.

```markdown
---
paths:
  - "lib/**/*.ts"
---
```